A procurement analyst has to compare several AI vendors and would like to see which criteria another company used when it made the same choice. Chronograph, a financial services company that runs a portfolio monitoring and analytics platform, selected Claude Enterprise after evaluating alternative platforms. Anthropic's case study lists three factors that Chronograph's team identified. The first was Anthropic's commitment to AI safety, which aligned with the strict security requirements for financial services. The second was Claude's reliability for mission-critical applications. The third was the Model Context Protocol (MCP) and its ability to connect multiple business systems. That last point matched a known problem, since Chronograph's data was scattered across HubSpot, Notion, Linear and internal databases. The analyst can record these as Chronograph's own reasons.